To let Claude Tag sessions authenticate as a Google Workspace user, store a Google Cloud service account's JSON key file on their Bundle and put the user's email address in `subject`. With a null `subject`, the service account itself is the identity. Claude Tag uses the `key`, which no response returns, and the space-separated OAuth scopes in `scope` to get the access token it sends. This credential type is `gcp_service_account_key` in the beta Create Bundle Credential endpoint of the Claude API.

```json
"auth": {
  "type": "gcp_service_account_key",
  "key": "<JSON key file contents>",
  "scope": "<scope>",
  "subject": "ana@example.com"
}
```